`ant auth status` is the check for where the `ant` CLI, the command-line tool for the Claude API, is logged in at present. It confirms two things about the login: the organization and the workspace. The same command also gives a warning if an environment variable is overriding the login.

```bash
ant auth status
```